**Holding what the user typed**

In an app built on async tools with the Claude Messages API, a user might type a new question while tools are still working. That text can't always go out at once. If a server tool call or MCP connector call has no result yet, or Claude's code from programmatic tool calling is partway through a run, store the question. Send it after a response in which all such calls and runs have finished. Until then, `tool_result` is the only block type that the `user` message may hold.